A long Claude API conversation can outlive a signed link to one of its files. Replacing the expired link with a fresh signed URL alters the text of an earlier message, yet it is safe on Claude models with preserved thinking as long as the file is the same. The reason lies in the prefix check, which can reject a request whose earlier content changed: for a file given by URL, that check looks at the fetched bytes, not at the address.